**Q: Before I add Eulerian Marketing Platform to Claude: am I right that it handles live numbers as well as batch reporting?**

A: Yes. The Claude marketplace listing for Eulerian Marketing Platform, the MCP integration that links Claude to a Eulerian Technologies account, says that Claude can query both real-time and batch analytics data, across any dimension or metric. Three more abilities sit in the same Analytics & Reporting area. Claude can run flat aggregate reports, it can schedule automated reports, and it can generate AI-powered insights from your traffic and conversion data. A real-time question about conversions and a scheduled report on traffic both fall within what the integration covers.